A developer who wants to see the Claude Agent SDK working inside a small chat application can find an example in the GitHub repository anthropics/claude-agent-sdk-demos. The project is deliberately a demo: a minimal chat application whose purpose is to show the SDK in use, with a browser interface in front and a server behind it. It is named Simple Chat App, and its code sits in the repository's `simple-chatapp` directory.